The Workday Developer Agent plugin for Claude Code sets up a handoff between two agents. When a developer asks Claude to create, scaffold, edit or fix a Workday Extend app in a project that is open in VS Code or Cursor, Claude passes the task to Workday Developer Agent, Workday's purpose-built agent for Extend development. The Developer Agent, rather than Claude, does the file work.